The Claude Cookbook hosts its latency optimization notebook at https://platform.claude.com/cookbook/latency-optimization-latency-optimization. The notebook is titled "latency optimization on the Claude API" and can be run. It gives developers a hands-on example of a latency eval, an evaluation of how long responses take, and it builds that eval for a sample agent.